**Does a fallback leave conversation text behind for routing?**

It doesn't. When a fallback model answers a Claude API request, what the API keeps in order to route the next turns is the model's ID and a hash of how the conversation begins, with no content. If customer-managed encryption keys or zero data retention (ZDR) apply, the API records nothing at all for this purpose, so later turns aren't routed directly. The behavior this record supports is sticky routing, part of server-side fallback (beta).